**Is there a Claude plugin aimed at Solidity work? I write smart contracts and want my coding agent to have skills for that language.**

Yes. Solidity Workbench is a plugin listed in the Claude marketplace at claude.com/marketplace/plugins/solidity-workbench, and its listing describes it as "Solidity skills for coding agents." The page has an "Add to Claude" link for adding the plugin. Under "What's included," the listing shows one item, a skill named storage-optimizer, which deals with reducing the storage that a Solidity contract pays for. The description also names the Solidity Storage Optimizer and says it lowers storage cost through fewer slots per record and reuse of freed slots.